Two teams at an insurer's IT department use Claude Code through Amazon Bedrock. The GitHub team's finished changes get committed and pushed for them, while the Azure DevOps team gets a review and nothing pushed. Their lead, Dana, suspects a broken install.

The difference comes from the code host. `/ship` is the Claude Code command that opens a pull request, reviews it, and works on feedback. On GitHub, everyone who has `/ship` gets its commit, push, and replies. On GitLab, Bitbucket, and Azure DevOps, these aren't available with a Claude API key or in a HIPAA-ready organization, and aren't yet available through a Claude apps gateway or a cloud provider such as Amazon Bedrock.

Those sessions can still get a review and a limited watch (Claude's ongoing work on the pull request). Dana's team can commit, push, and open the pull request themselves, then type `/ship`.